**Size limits for `Raster`, `Image`, `Svg`, and `Shader`**

`Raster`, `Image`, `Svg`, and `Shader` each have a size limit in Claude Code mods, the plugins that can draw in the interface. One `Raster` may be 512 columns and 256 rows. One `Image` may be 255 columns and 255 rows. One `Svg`'s `source` may hold 131,072 characters, and a `Shader`'s `values` may hold eight numbers. The limits for a whole tree apply in addition to these.